**Should I just stay on extended thinking for good?**

*My Claude API request came back with the message below. Switching the request to extended thinking looks like the easy fix, so I plan to leave it that way permanently. Any downside?*

```text
adaptive thinking is not supported on this model
```

Treat that switch as a stopgap. This 400 `invalid_request_error` means that the Claude model you called has only extended thinking, and extended thinking is deprecated. The lasting fix is a move to a model that has adaptive thinking, the mode in which Claude skips thinking on requests it can answer directly. Use extended thinking on your current model only until that move is done. To confirm what a candidate model accepts, read `capabilities.thinking.types` from the Models API.